Organization setup is the first stage of offering Enterprise Frontier Safeguards (EFS) to customers, and a company does it only once. EFS for customer traffic is a beta feature that places customers' safety data in a bucket held by the company or by the customer. During setup, the company accepts the terms, connects its bucket and creates its workspaces. The onboarding path that follows depends on two answers: whether end users can send open-ended prompts and get open-ended output, and who holds the key and bucket.